# Troubleshooting: Claude for Outlook saw content connected to a blocked label

**Applies to:** Claude for Outlook on Enterprise plans, when you are signed in with an account in a Claude organization that blocks Microsoft Purview sensitivity labels. A blocked label is one your organization chose so that Claude does not read the email or document carrying it.

**Symptom: Claude read the wording of a blocked email inside a reply.**
Look at the label on the reply itself. Quoted text in a reply, forward, or draft falls outside label blocking unless that reply, forward, or draft has a blocked label of its own. The label on the original message does not protect the quoted copy.

**Symptom: Claude knew the subject line of a blocked email.**
Check whether you had several emails selected. With a multiple selection, Claude can see the subject of every email in it, and blocked emails are included.

**Symptom: Claude worked with a meeting or an event.**
This is a known limit. Label blocking performs no check on calendar items, which means meetings and events.

**Symptom: Claude read a blocked email on a computer where the add-in was new.**
The add-in may not have had your organization's list of blocked labels yet. If the list cannot be loaded, as can happen the first time you open the add-in on a device, Claude may read and work with blocked content until the list arrives. The same limit holds for Claude for Excel, PowerPoint, and Word.

To confirm that blocking is active, select an email with a blocked label that was sent from another account. The task pane should show "Claude is unavailable for this email".